Some failure and refusal records in Claude Code's OpenTelemetry export show no effort level at all. This happens when Claude Code sent none with the request, and one such case is a model without effort support. When a level was sent, the `claude_code.api_error` event for failed requests and the `claude_code.api_refusal` event for refused requests report it in the attribute named `effort`.